Every night, an online furniture retailer generates thousands of product descriptions through the Batch API, each starting with the same style guide. The developer wonders whether saving money on the repeated guide means giving up the batch discount.

He doesn't have to choose. Prompt caching on Claude Platform reuses a stored prompt prefix, and its price multipliers stack with other pricing modifiers, including the Batch API discount, long context pricing and data residency. His cost model should apply the cache write or cache read multiplier together with whichever modifiers are in effect.

One more rule matters on a model priced by prompt length: cache reads and cache writes count toward the request's prompt length. Claude Haiku 5.5, for example, has one set of rates for prompts up to 100,000 tokens and another above that, and tokens served from the cache are included when measuring which side a request falls on.